Two access requests land on the desk of the technical lead at a tabletop-game rules helper. A backend developer asks for top-level rights so he can send prompts, count tokens and process environment work. An operations colleague asks for ordinary rights so she can manage external keys and list usage analytics. On Claude Models on Google Cloud (Anthropic managed), the two requests are backwards.

The developer's tasks map to `messages.create`, `messages.countTokens` and `environments.processWork`. All three are Google Cloud IAM permissions on workspace resources, and `roles/claude.user` already includes them.

The colleague's tasks map to `externalKeys.*` and `usageAnalytics.list`. These are checked on the Anthropic organization, and `roles/claude.admin` is the only predefined role that holds organization-level permissions.

The lead grants `roles/claude.user` to the developer and `roles/claude.admin` to the colleague, both on the Google Cloud project. Admin also contains everything User has.